**Q: A colleague told me Domino Datasets can be versioned and used by more than one project, and that the Domino Data Lab plugin for Claude covers this. Did I understand correctly?**

You did. The Domino Data Lab plugin in the Claude marketplace includes a component named domino-datasets for working with Domino Datasets, which the plugin's listing calls "high-performance, versioned filesystem storage". Versioning is handled through snapshots, and sharing across projects is one of the listed topics. The component also covers creating datasets and mounting paths, for which the listing gives `/domino/datasets/`. Both things your colleague mentioned, versions and cross-project sharing, fall within domino-datasets.